Netlify Skills goes into practical detail on Netlify development. According to the marketplace listing for this Claude Code plugin, its skills cover Drizzle ORM setup for Netlify DB (Netlify's managed Postgres), edge function middleware with the Deno runtime, and CDN cache control. They also cover image transformation URLs, configuration in the `netlify.toml` file, and deployment workflows.